**Finding an RBAC role's permissions from Rust**

To learn which permissions a role-based access control (RBAC) role has, a program requests `GET /v1/organizations/rbac_roles/{rbac_role_id}/permissions`, with the role identified in the path. The permissions come back as `BetaRbacRolePermission` items inside a `Page<BetaRbacRolePermission>`. In anthropic-sdk-rust, Anthropic's Rust SDK, the beta method that performs this request is `client.beta().organization().rbac_roles().permissions().list(PermissionListParams)`.

```rust
// permission_params is a PermissionListParams
// GET /v1/organizations/rbac_roles/{rbac_role_id}/permissions
let page = client.beta().organization().rbac_roles().permissions().list(permission_params).await;
```